A man weighing a job offer in another city asks Claude for advice. He needs the full recommendation, and he worries that reflection questions might crowd out or replace the actual answer.

Under the discernment-nudge skill, published in Anthropic's anthropics/skills GitHub repository, the order is fixed. Claude is told to always answer the question completely first. The "nudge," two or three follow-up questions that help the user check facts, probe reasoning or notice missing context, comes afterward. It is plain text, appended after a blank line at the end of the answer, and it should be easy to skip. The skill aims to add a moment of reflection without getting in the way of the answer itself. He gets the whole recommendation, then a short block he can read or pass over.